**Q: Doesn't the Claude Agent SDK cookbook README put Claude Code's success down entirely to how well it codes?**

It doesn't. The README for the Claude Agent SDK recipes in anthropics/claude-cookbooks says that Claude Code has emerged as one of Anthropic's most successful products, "but not just for its SOTA coding capabilities", where SOTA stands for state of the art. According to the README, the true breakthrough lies in something more fundamental, which it states as "Claude is exceptionally good at agentic work". The README illustrates this with abilities such as breaking complex tasks into manageable steps autonomously and making decisions about which tools to use and when.